**`toolPolicy` on built-in server entries**

`toolPolicy` sets approval behavior per tool, and each built-in server entry in Claude Desktop on third-party (3P) deployments accepts it just as any managed server does. Built-in servers are the MCP servers bundled in the app. Without a policy, Claude asks the user before each call to a built-in write tool. There are two exceptions: a task running in Auto mode, where a safety classifier decides on calls, and, for most Microsoft 365 write tools in Claude Desktop 20.12914.0 or later, a Code session in Auto mode or bypass permissions mode.